A fitness app generates weekly workout plans as JSON using structured outputs on the Claude API. Its cost tracker adds up only the requests that produced a saved plan, and its parser reads the first content block without checking that one exists. Both shortcuts break on the same rare response.

On models later than Claude 5.5, a response that doesn't match the schema can end with `stop_reason: "schema_enforcement_failed"`. In such a response `content` can be empty, and the JSON can be cut short or missing altogether. Code that indexes into `content` or decodes the text may therefore fail, so the parser should run only when `stop_reason` is `end_turn`.

The cost tracker needs a fix too: a `schema_enforcement_failed` response is billed even though it has to be discarded. The app should count those responses alongside the ones it could use.